**Getting past a project's message block in Claude Code**

A repository's `.claude/settings.json` may hold or refuse messages from other Claude Code sessions more strictly than you want. From v2.1.361, three things displace that value: setting the same key through `--settings`, through managed settings (the user-writable Windows HKCU registry does not count), or through a `.claude/settings.local.json` file that is not tracked by git. Writing `accept` in that untracked local file makes Claude Code disregard the key in both project files. Without any of these, the stricter project value stands. The key is `crossSessionInbound`.